An error code of `content_too_large` in a `web_fetch_tool_result` block can mean that Claude's web fetch tool retrieved a PDF that would push the request past the PDF page or size limits. Those limits are measured across the request, so PDFs and images already present in the conversation count toward them. Taking earlier PDFs or images out of the conversation can make room and let the same fetch succeed.

```json
{
  "type": "web_fetch_tool_result",
  "tool_use_id": "srvtoolu_a93jad",
  "content": {
    "type": "web_fetch_tool_result_error",
    "error_code": "content_too_large"
  }
}
```